What If the Lookout Built This, a plugin in the Claude marketplace by Lex from SigmaStudioz, covers both building and shipping in its review. On building, the listing says that the review covers the cheapest working version made from what is already at hand. On shipping, it covers the first version, which goes to one real person nearby.